Authors of gateways and client libraries need their accidental history edits to fail loudly during testing, no matter which Claude model with preserved thinking the test calls, whether Claude Haiku 5.5 or Claude Opus 5.6. An edit to earlier context can invalidate later thinking, and callers might not be able to spot what the middleware did. The Claude API offers a value that produces the error across all of those models: run the tests with `"error"` as the `prefix_mismatch_behavior`.